Halfway through installing a contracts plugin, Fatima is asked whether it should apply to this project only or to all projects. The narrower option looks safer, but her agreements are in her Documents folder.

The QUICKSTART.md of Claude for Legal, Anthropic's repository anthropics/claude-for-legal, says to pick user scope, meaning all projects, when `/plugin install` asks. It concedes that this is counterintuitive. Project scope blocks the plugin from reading files outside the project folder, and most skills need to read the user's files.

According to QUICKSTART.md, user scope gives the plugin no extra file access. The plugin can only read files that the user explicitly points it at or that are in the current directory. What changes is that it works from any folder instead of one, so Fatima chooses user scope.